Kwame leads a data analytics group whose members work in a container built for Python. He is short on time and wants the ordinary, recommended way to add Anthropic's command-line coding tool to that container.

The notes for Anthropic's claude-code devcontainer feature recommend, for most setups, explicitly adding two features in devcontainer.json, the file that configures the dev container. One is the Node.js feature and the other is the Claude Code feature:

```json
"features": {
    "ghcr.io/devcontainers/features/node:1": {},
    "ghcr.io/anthropics/devcontainer-features/claude-code:1": {}
}
```

The first line supplies Node.js. The second line installs the Claude Code CLI globally, and it requires Node.js and npm to be available in the container. Listing the Node.js feature is one of three ways to meet that requirement. With it in place, Kwame doesn't depend on the claude-code feature's automatic Node.js installation, which is only best-effort.